A recipe app's team deleted its old `acme/api` repository and created a fresh one under the same name. The developer wonders whether the access script for Claude in Slack will now be rejected.

The Claude Tag API (beta, Claude Enterprise organizations only) stores repository access in a Bundle attached to Slack channels or workspaces. It refuses former names in a repository update, with exceptions when another repository has taken the name and you're allowed to add it. The name is accepted if:

* The original repository was deleted or transferred, as here.
* The request also carries the renamed repository's current name, as in `["acme/api", "acme/api-v1"]`, which grants both.
* The list holding the repository changed after the rename, so the Bundle already stores the new name.

Acceptance grants access to the repository that now has the name, and a renamed repository left out of the list is removed.